Before Claude can answer a question from your Drive files or create a new file there, the conversation needs access to Drive. That switch sits behind the **+** button at the lower left of Claude's message box. In the menu that opens, **Google Drive** is listed under either **Connectors** or **Plugins**. Turning that entry on activates the Google Drive connector for the conversation, provided you have already connected it to your Google account from your connector settings.